A developer building an invoice reader for a plumbing business notices that the first invoice after a new output format ships takes noticeably longer than the ones that follow. The app runs on Claude Haiku 5.5 and asks for JSON with a fixed shape.

That pause is expected behavior of structured outputs, the Claude Platform feature that makes a response follow a JSON schema. On Claude Mythos Preview and every model numbered 5.5 or lower, the Claude API compiles each schema into a grammar and stores the result in a cache. Compilation happens the first time a specific schema is used, and that request carries additional latency.

The developer can confirm the cause by sending the same schema twice and comparing timings. The later request reuses the cached grammar and returns much faster, so latency measurements should treat the first request separately.